A request such as "ask todd to do the PSR for oracle" has three pieces of shorthand that need resolving. In this made-up case, "todd" is Todd Martinez, a Finance lead who prefers Slack; "PSR" is the Pipeline Status Report, a weekly sales doc; and "oracle" is the Oracle Systems deal, not the company. "Without memory, that request is meaningless," says the document that offers the example to show its goal of transforming shorthand into understanding. That document is the memory-management skill of the productivity plugin in Anthropic's anthropics/knowledge-work-plugins repository.